Marcus, a chief technology officer at a small software firm, is writing notes for his board and wants to cite advice he heard in an online talk hosted on claude.com. He is unsure whether to present it as the host company's position or as the opinion of the person who spoke.

If the talk was part of the Guest Lecture Series: Leadership in Engineering, he should credit the speaker. The series states: "Views expressed are the speakers' own, not Anthropic's." Anthropic invited outside guests, leaders who have built and scaled engineering organizations at what it calls "some of the world's most influential technology companies." They were asked to share the lessons that have helped them lead through the shift that AI has brought to engineering leadership. Marcus can therefore name the guest as the origin of the advice and describe Anthropic as the party that extended the invitation.